Before suggesting AI training to her bioinformatics group, Hannah wants to see the route it takes from beginning to end. She has sat through workshops that were a loose pile of tips, and she would rather know the topics in advance.

AI Fluency for Scientists (beta) on Claude Academy is organized into six sections:

1. Lay the groundwork
2. Give AI the context and goals it needs
3. Build good habits for working with AI
4. Learn to work agentically
5. Find the edge of Claude's evolving capabilities
6. Set benchmarks for the progress that matters to you

Each one ends with a concrete result. The habits section leaves learners with seven habits that apply to any AI tool. The agentic section, about handing over whole workflows, ends with a tested skill (saved instructions for Claude) and an agent that reports on their field weekly.